**Less waiting at the start of scripted runs**

Ji-ho runs Claude Code from a nightly script with `claude -p`, many times in a row, so each moment spent at launch adds up. He wants to know whether a newer version does less work before it gets going.

Claude Code 2.1.283 improved startup in several ways. Neither `claude -p` nor Claude Code Remote loads the interactive UI anymore. Two other pieces, the auto-mode classifier's rules and the Artifact tool, now load on first use instead of at launch.

The release also improved first-request latency: the first request reuses the preconnected API connection. Ji-ho gets these changes by running his `claude -p` script on 2.1.283 or later.